**Create tunnel does not connect anything**

**Create tunnel** in the Claude Console provisions an MCP tunnel and opens its detail page, but it establishes no connectivity. For MCP tunnels on Claude Platform (research preview), connectivity arrives once two conditions are met: the tunnel stack, which you run inside your network, dials in with the tunnel token, and a CA certificate is registered on the tunnel.